An engineering lead at a scientific software firm must recommend a language model and doubts that general leaderboards say much about lab data. He looks for an example of how a comparable company made the choice.

Benchling, the R&D platform for biotech, offers one. Anthropic's case study says Benchling selected Claude in Amazon Bedrock after a rigorous evaluation that used domain-specific benchmarks, meaning tests tied to its own field, with real scientific data and workflows. According to the case study, Claude 3.7 Sonnet consistently outperformed other models in that evaluation on three counts: accuracy, flexibility and comprehension of scientific content. The result describes Claude 3.7 Sonnet against the models that Benchling tested when it made its selection. The method was to test candidates on the data and workflows that scientists actually handle.